Firmware engineers at a drone maker ask an internal Python bot about low-level C. The bot's owner wants the smallest possible change so that a question refused by `claude-opus-5-5` is tried again on `claude-opus-4-8`.

Client-side fallback, in beta, does this with one addition to the client. Import `Anthropic` and `BetaRefusalFallbackMiddleware` from `anthropic`, and pass the middleware a list of fallback models, each written as `{"model": ...}`. Then call the beta Messages method with the primary model. The value of `response.model` shows which model served the request.

```python
from anthropic import Anthropic, BetaRefusalFallbackMiddleware

client = Anthropic(
    middleware=[
        BetaRefusalFallbackMiddleware([{"model": "claude-opus-4-8"}]),
    ],
)

response = client.beta.messages.create(
    model="claude-opus-5-5",
    max_tokens=1024,
    messages=[{"role": "user", "content": "How do I prevent buffer overflows in C?"}],
)
print("Served by", response.model)
```

Should both models decline, the call returns the last refusal instead of raising an error.